**Is something other than Claude Code using a developer's gateway token?**

*Suspect a script is riding on one dev's Claude apps gateway token. How do I check?*

Pull that developer's `inference` audit events from the gateway's stderr output and read the `user_agent` field. This check needs Claude Code v2.1.340 or later on the gateway server.

Requests from Claude Code and Claude Desktop carry a value that either begins with `claude-cli/` or contains `Claude/`. Anything else suggests a different program is sending requests with the token.

Treat a normal-looking value with caution. Another program is able to send the very same string as Claude Code, and the Claude apps gateway has no way to verify which program is signing in. An unexpected `user_agent` is a useful signal, but an expected one doesn't prove the traffic came from Claude Code.